**Two model defaults to check alongside adaptive thinking**

Model defaults for thinking can shift when a Claude API migration to adaptive thinking also changes the model. Two need checking:

* **Thinking text.** Claude 4.7 and later models, such as Claude Opus 5.6, return it empty until `display` is set to `"summarized"`.
* **Earlier thinking blocks.** Claude 4.6 and later models keep them in the context and bill them as input. Claude Haiku 4.5 strips them.

An application that shows thinking to its users is affected by the first default, and one with multi-turn conversations by the second.